The product owner of a homework-help app wants questions answered and screened for safety issues without one job waiting on the other. He also wants more than one opinion on borderline answers.

Anthropic's March 5, 2026 article "Common workflow patterns for AI agents—and when to use them" recommends parallel workflows, where several agents run at once, when work divides into independent subtasks or when multiple perspectives on the same problem are needed. It gives three forms to consider:

- Sectioning, where different agents handle different aspects, such as one processing queries while another screens for safety issues
- Evaluation, where each agent assesses a different quality dimension
- Voting, where multiple agents analyze the same content and their assessments are aggregated

His first wish matches sectioning. His second matches voting, with several agents reading one answer and their assessments combined.